# Tool loops without thinking: four constraints

A tool loop is the stretch of a turn in which Claude calls a tool, receives the result and carries on. On the Messages API, some models can run such a loop with thinking turned off: Claude Haiku 5.5 and Claude Opus 5 through `thinking.type` set to `disabled`, and Claude Sonnet 5.5 through `between_tools`, which removes up-front thinking. Four constraints shape an application built this way.

The first concerns output quality. A model with no thinking, such as Claude Haiku 5.5 under `disabled`, begins its answer or first tool call immediately. It can leave out a tool call that the task required, or it can write the call as ordinary text. Tasks with several steps lose quality when thinking is off.

Effort is the second. It still governs text and tool calls when thinking is off, but several models, including the three named above, allow thinking off only at `high` effort or lower. On the models with this ceiling, effort also can't change partway through a conversation, so the level has to be settled at the start.

Timing comes third. An application that wants to switch `thinking.type` does so between turns and never in the middle of a tool loop. The switch has a price: cached messages miss, and any thinking blocks retained from earlier turns continue to be billed as input.

Finally, two features that manage thinking blocks conflict with the setting. A request that has thinking off returns a 400 error if it uses thinking block clearing, and it does the same if it includes the `block_binding` field of preserved thinking. Both have to be left out of such requests.